"Evaluating and improving Replit Agent at scale" is a session from Anthropic's Code with Claude event in San Francisco. It was given by Michele Catasta, President & Head of AI at Replit, with Anthropic's Hannah Moran joining him. The session covered ViBench, a public vibe-coding benchmark from Catasta's team, and the offline/online evaluation loop behind Replit Agent. Its page on claude.com offers a recording.